Testers of Kofi's bedtime-story app say the narrator responds quickly but sounds like someone reading a list of unrelated lines. His Python code waits for each period in Claude's streamed reply and then sends that sentence alone to ElevenLabs text-to-speech (TTS).

The Claude Cookbook's ElevenLabs voice assistant notebook describes this trade-off. Synthesizing one sentence at a time achieves excellent latency, but the audio sounds disconnected and unnatural. Prosody, meaning the rhythm, stress and intonation of speech, does not flow smoothly from one sentence to the next. The cause is missing context: the TTS model does not know what comes next, so it treats every sentence as a standalone utterance.

For natural narration, Kofi can switch to the ElevenLabs WebSocket API. It accepts Claude's text chunks as they arrive and keeps context across them.